After updating a travel-itinerary agent to the newer team format, a developer notices two oddities. Options never mentioned in the update are switched on, and a session opened yesterday still behaves the old way.

Both are expected in Claude Managed Agents (beta). Changing the type of an agent's `multiagent` block, for instance from `coordinator` to `multiagent_20261001`, replaces the whole block. Any member left out of the `agents.update()` call takes its default. On `multiagent_20261001`, `workflows` (background runs of many agents) defaults to enabled, and so does `subagents.inline_agents`, which lets the agent delegate to agents it defines itself. The update should therefore spell out every member that matters, such as `workflows: {"type": "disabled"}` if runs aren't wanted.

Existing sessions keep the old block, which explains yesterday's session. To see the new configuration at work, the developer creates a fresh session.